# Measuring Claude usage: what the Ruby SDK gained in mid-December 2026

An organization can observe its use of Claude through usage and cost reports, through analytics, and through traces from its own client. Three releases of the Anthropic Ruby SDK extended these views.

**Usage and cost reports.** These reports have a product filter, which narrows them by product. Claude Meetings joined that filter in 2.21.0 (2026-12-14), and Claude Science followed in 2.23.0 (2026-12-18). Version 2.21.0 also brought chat and session tags to the reports. On the tagging side, it added `allow_on_chats_and_sessions` to Project tag keys. One more spending-related addition came in that release: the API began reporting automatic approvals of spend-limit increases.

**Analytics.** Organization plugin analytics gained plugin IDs in 2.22.0 (2026-12-16). Two days later, 2.23.0 extended the per-user picture in two places. User analytics received counts of connector file uploads and downloads, and the analytics users report received each user's tagged request count.

**Client traces.** OpenTelemetry is an open standard for tracing, in which a span records one operation. From 2.21.0, the Ruby client added the refusal category to its OpenTelemetry spans. This change was made in the client, whereas the report and analytics additions were API features.

A team that wants every one of these additions needs 2.23.0 or later. A team interested only in chat and session tags, Claude Meetings and refusal categories on spans can get them from 2.21.0.